**Q: Retained specimens and data: what storage details does the FDA/NIH protocol template in Anthropic's clinical-trial-protocol skill ask for?**

Section 10.1.4 of `FDA-Clinical-Protocol-Template.md` (anthropics/healthcare repository) asks the protocol to specify four things:

- The location or locations where specimens or other data will be maintained, if other than the clinical site.
- How long the specimens or other data will be stored.
- Whether the site's Institutional Review Board (IRB) will review future studies.
- The confidentiality protections for any future studies that use the stored specimens or data.

As examples of such protections, the template mentions specimens that are coded, bar-coded or de-identified, and identifying information redacted from audio recording transcripts.